Testing a configuration and keeping it are separate decisions when latency changes to a Claude API workload are compared on an eval. A configuration here is one combination of model, effort and thinking. Keeping it depends on a number written in advance along with a test, such as the interval over tasks having its lower end at or above that number. The number has no say over what gets tested. It is the quality bar of the measured latency search, chosen by the user or left at the default.